# Following one call from agent to MCP server

An agent named "Ticket triage" runs in Claude Managed Agents and needs to read tickets from `https://mcp.example.com/mcp`. The operator of that MCP server accepts workload authorization grants, a beta feature available by request. A grant is a short-lived JWT that identifies an agent and its organization.

**The request.** Anthropic posts the grant to the operator's token endpoint in the `assertion` parameter, with no client ID or secret. The `resource` parameter is the MCP server's URL and `scope` is `tickets:read`.

**The caller.** While verifying the grant, the authorization server reads `agent_id`, which Anthropic has set to `agent_011CYm1BLqPXpQRk5khsSXrs`, the agent making the call. Had the call come from an inline agent or an outcome evaluation, the claim would show the ID of the session's agent.

**The response.** All checks pass, so the server issues a bearer token and limits its audience to the `resource` value:

```json
{
  "access_token": "eyJhbGciOiJSUzI1NiIs...",
  "token_type": "Bearer",
  "expires_in": 300,
  "scope": "tickets:read"
}
```

The response has four fields and deliberately omits a refresh token.

**The MCP call.** When the token reaches the MCP server, it goes through the validation that any other access token would receive.

**The renewal.** Because the response stated `expires_in`, which it always should, Anthropic can renew the token before it lapses. It does so by signing a fresh grant, and the authorization server runs its checks on that grant before issuing the next token.